With the AWS account and tooling ready, a developer at a sports statistics company expects to file an application before lunch. His product writes match recaps with Claude on Amazon Bedrock, and he wants broadcasters to have retained prompts and responses kept in customer-controlled storage. He has spoken only to his AWS contact, and he is an ordinary member of the company's Anthropic organization.

Two prerequisites for applying as an Enterprise Frontier Safeguards (EFS) platform on Bedrock are still missing. Permission to apply has to come from both account teams, Anthropic's and AWS's, so the conversation with AWS covers only half of it. The company also needs an Anthropic organization with the `ant` CLI signed in as an Organization Admin, which means he needs that role or a colleague who holds it. A platform here is a company serving Claude to its own end customers through Bedrock.